An Etsy seller who wants review responses that sound like their own writing can find a Claude marketplace plugin for that purpose. Its listing describes four things Claude does: reading the seller's recent reviews, drafting a polite answer to each, helping with the bad ones, and showing the points buyers most often praise or complain about. The plugin is called Review Replies for Etsy, and its page is claude.com/marketplace/plugins/review-replies-for-etsy.